**If Claude makes easier and harder versions of a worksheet with k12-lesson-differentiation, I figured the lower group would get fewer problems or simpler numbers. Is that how it works?**

That is not what the skill allows. Before handing materials over, the `k12-lesson-differentiation` skill in anthropics/k12-teacher-skills has Claude read the Claude Docs and the canvas artboards back, compare them with `differentiation.json` (the lesson's content file) and fix any mismatch. Each worksheet must set the same tasks the plan says it does: the same number of tasks, with the same numbers and the same level of thinking. Only the scaffolding and extension differ between groups. The exit ticket must also read the same everywhere it appears.